A client-service associate has both Wealthbox and Redtail connected. The family's name turns up nothing in the first, and he assumes the sensible next move is to check the second.

Anthropic's estate-and-tax-brief skill, in the Claude for Financial Advisors plugin, forbids exactly that search. Which system holds the household is the advisor's to say, so Claude must not read or search the second overlapping system before the advisor names the book of record. The question comes as soon as the first name search returns, whatever it returned: a match, several candidates (which go in the same question), nothing at all, or an error Claude can't read. No other call to either system comes first. The skill's example question folds in the missing name:

"I couldn't find the Vasquez household in Wealthbox — is Redtail their book of record, or do they go by another name?"